**`tmux -CC` and Claude Code fullscreen rendering**

`tmux -CC` starts iTerm2's tmux integration mode, in which iTerm2 renders each tmux pane as a native split rather than letting tmux draw to the terminal. Claude Code's fullscreen rendering (a research preview) is incompatible with it. The alternate screen buffer and mouse tracking don't work correctly there: the mouse wheel does nothing, and double-click can corrupt the terminal state. Don't enable fullscreen rendering in `tmux -CC` sessions. Regular tmux inside iTerm2, without `-CC`, works fine.